# Sequence of the single-agent-loop-kit audit, from prompts to agreed verdicts

The skill in Anthropic's single-agent-loop-kit repository opens with Step 0, an audit of a multi-agent system that may be moved toward one agent loop. The code stays untouched throughout. The skill lays out Claude's work in this order.

**Earlier in the step.** Claude finds every agent, adds one row for each to `single-loop/inventory.tsv`, and assigns each a verdict, the decision on what happens to that agent.

**Prompts are read.** Each agent's prompt gets read, including the router's. Claude notes what the fold step (which turns a subagent into a skill, tools, or both in the main agent) is going to need. Those findings are destined for the plan's "Prompt notes" section.

**The plan is written.** Claude makes `single-loop/PLAN.md` by copying `templates/PLAN.md`, then completes all sections but two.

**The check-in happens.** Using the layout in `SKILL.md`, Claude reports under Found a verdict table that gives each subagent one line and its single strongest piece of evidence. Found also names the verdicts Claude is least sure of, counts the open questions that only an owner can answer, and says that these are in `PLAN.md`.

**The person agrees.** Claude is told not to build on any verdict that the person has not yet seen. Once agreement comes, it ticks "Verdicts agreed" in the plan's status list.

**After the audit.** The two skipped sections are completed later. Step 1 fills in "Evals", and "Changes" grows as each change is made.